# How to create and rotate a webhook secret for MCP Events

In the Model Context Protocol (MCP) Events extension (SEP-3415, created 2026-10-05, status Final), the HMAC signing secret deserves care, because HMAC is the sole mechanism defined for authenticating the MCP server to the callback endpoint. That choice follows Stripe, GitHub, Slack and Twilio, and limits the server's credentials to one secret per subscription.

1. **Generate the secret on the client side.** The server never creates one. Client SDKs SHOULD use a cryptographically secure random generator (CSPRNG) by default. The value is `whsec_` followed by base64 that decodes to 24 to 64 bytes, and servers MUST reject any other form.
2. **Make sure the receiver holds it.** The gateway or receiver can then verify the very first POST with no coordination after the subscribe. A subscription aimed at an endpoint that did not originate the secret fails verification by construction.
3. **Subscribe with an `https` callback.** `delivery.secret` is REQUIRED. This fragment of an `events/subscribe` request shows the two fields:

```json
{
  "delivery": {
    "url": "https://example.com/hooks/",
    "secret": "whsec_<base64>"
  }
}
```

A `delivery.url` that is not `https` MUST be rejected with `InvalidParams`, to keep event payloads and the secret out of cleartext.

4. **Rotate on a refresh.** Send a new `delivery.secret` in a refresh call, and the idempotent upsert replaces the stored one. Only the client can start a rotation.
5. **Accept either signature in the grace window.** The server SHOULD dual-sign briefly with both secrets, giving a `webhook-signature` header of the form `v1,<sigA> v1,<sigB>`. The receiver accepts when any listed signature verifies, so in-flight deliveries pass under either secret.